**I saw `org_taint_added` in our Compliance API activity feed and the word "taint" worried me. What is it, and why is `workspace_id` empty?**

A taint is a compliance marker, such as the one recording an organization's HIPAA configuration. The `org_taint_added` activity in `GET /v1/compliance/activities` is logged when such a marker is added to an organization, and the `taint` field tells you which marker it was. The `workspace_id` field shows the scope: when the marker was applied to a workspace, it contains that workspace's tagged ID, and when the marker was applied at organization scope, it's unset. Both `taint` and `workspace_id` are optional and can be null.